**Q: Is a reranker just another embedding model? Do I get vectors back from it?**

A reranker is a separate kind of product from an embedding model. You give a Voyage AI reranker a query and a list of documents, and it returns those documents ranked by how relevant they are to the query. For example, pass it "how do I reset my router" along with twenty help articles, and the articles come back in order of relevance to that question.

Rerankers are called with `rerank()`, while Voyage AI's text embedding models use `embed()`. Four are available: `rerank-3`, `rerank-3-lite`, `rerank-2.5`, and `rerank-2.5-lite`. Each of the four has a context length of 32,000 tokens.